**Analysis review: making a Pathology Explorer result checkable**

A junior researcher submitted a draft comparing nuclear shape across slides, produced in Claude with the Owkin connector. That connector provides Pathology Explorer, Owkin's AI agent for H&E pathology slides from the TCGA database (Research Use Only). The reviewer left four comments.

**1. Describe the measurements precisely.** The draft speaks of "cell size". The morphological features concern the nucleus, and they are averages. For each cell type, `mean_area_{cell_type}` is the average nuclear area, `mean_circularity_{cell_type}` the average nuclear circularity, and `mean_perimeter_{cell_type}` the average nuclear perimeter. Please rewrite the methods in those terms.

**2. Look at a slide.** Claude can retrieve whole-slide images inside the chat interface, which builds confidence in the model output. Adapt a prompt such as:

```
Find the slide the most enriched in eosinophils from cohort TCGA_BRCA and plot it.
```

**3. Keep the underlying data.** The connector lets Claude retrieve raw data for independent verification or downstream analysis. A parquet export of one patient's cell type breakdown looks like this:

```
Export the breakdown of all cell types for patient TCGA-A2-A0YI-01Z-00-DX1.1CF2EC2D-C722-467F-8832-409B823E8D8F.svs in parquet format, so I can reproduce this analysis.
```

**4. Show that the model suits the question.** Ask Claude for an overview of the Pathology Explorer model. It can query the technical specifications, such as which cell types are supported and the pan-cancer training dataset, and the draft should record that this check was made.